Before recommending any new integration, an IT administrator at a logistics firm wants a plain answer to one question: what information would the company's AI tools be able to reach? A colleague has asked him about connecting Claude to Intercom.

The Intercom listing in the Claude marketplace answers this directly. It describes the Intercom MCP Server, the server behind the Intercom connector, and states that it "gives your AI tools access to customer data—conversations, tickets, and user data." Those three kinds of customer data are the ones the listing names.

He can check this against the listed tools. Conversations are covered by search_conversations and get_conversation, contacts by search_contacts and get_contact, and two further tools are called search and fetch. His reply to the colleague can name the three categories as the listing states them.